On Claude Sonnet 5.6, a mid-conversation `role: "system"` message (operator text appended to `messages[]` in the Claude API) is a poor fit directly after a question that asks only for a calculation's result, such as one ending in "Number only". In that position it can lead the model to skip thinking and give a wrong answer. Put the accompanying text in the user message, ahead of the question.

```json
{"role": "user", "content": [
  {"type": "text", "text": "<accompanying text>"},
  {"type": "text", "text": "What is 17.5% of 2,348? Number only"}
]}
```